A logistics company piloted Claude Code with four engineers and now wants to extend it to 350. Tomasz, the platform administrator, is tempted to take the pilot's generous per-person throughput and scale it straight up, but the total looks enormous.

For Claude Code used through a Claude Console (API) organization, larger teams have their own, smaller per-user recommendations for tokens per minute (TPM) and requests per minute (RPM):

- 50-100 users: 25k-35k TPM and 0.62-0.87 RPM per user
- 100-500 users: 15k-20k TPM and 0.37-0.47 RPM per user
- 500+ users: 10k-15k TPM and 0.25-0.35 RPM per user

With 350 engineers, Tomasz uses the 100-500 band: 15k-20k TPM and 0.37-0.47 RPM per person. The figures are lower than for a small pilot because fewer users tend to run Claude Code concurrently in larger organizations, and the limits are enforced at the organization level.